A Claude-powered market research agent's eval report shows zeros under latency, even though the runner times each case and saves it as `elapsed`. The developer also tracks pages read, which appears nowhere.

The full report viewer used with `/claude-api build-eval` reads side-channel performance keys from `results.jsonl` by exact name. Its default columns come from these:

```
latency_s
tool_calls
web_searches
usage: {input_tokens, output_tokens, cache_read_input_tokens, cache_creation_input_tokens}
```

Writing the timing as `latency_s` fills the latency column. When the runner did not track some defaults, or the flow's meaningful per-case fields differ, the developer declares a `perf_fields` list in `.claude/hillclimb/<flow>/_state.json`. The table then shows what was measured, including the page count, in place of zeros.